**The `audit-routes` example workflow script**

`audit-routes` is a small saved Claude Code dynamic workflow, written in JavaScript, that shows the typical shape of a script Claude generates to orchestrate subagents. The `meta` block names and describes it. One `agent()` call returns a file list as JSON, `pipeline()` runs an auditor per file, and the final line drops `null` results.

```javascript
export const meta = {
  name: 'audit-routes',
  description: 'Audit every route handler for missing auth checks',
}

const found = await agent('List every .ts file under src/routes/.', {
  schema: { type: 'object', required: ['files'], properties: { files: { type: 'array', items: { type: 'string' } } } },
})

const audits = await pipeline(found.files, file =>
  agent(`Audit ${file} for missing authentication checks.`, { label: file }),
)

return audits.filter(Boolean)
```